**How do I retire an agent I built with Managed Agents? Is there an archive call?**

Yes. The Claude API has an Archive Agent endpoint for Managed Agents, and the route is `POST /v1/agents/{agent_id}/archive`. You put the ID of the agent in the path, follow it with `/archive`, and send the request as a POST. The endpoint sits in the beta part of the Claude API, and the example requests carry the beta header `anthropic-beta: managed-agents-2026-04-01`. On the Claude API itself, the full URL takes this form:

```
POST https://api.anthropic.com/v1/agents/$AGENT_ID/archive
```

A successful call answers with status 200 and the agent object, whose type in the API is `BetaManagedAgentsAgent`.